**`tool_definition` in a Python SDK request**

A `tool` object of type `tool_definition` wraps a full tool definition inside a `tool_addition` block. This Claude Messages API beta needs `inline-tools-2026-09-15` and a model supporting mid-conversation system messages. Keep one non-deferred tool (no `defer_loading: true`) in `tools`. From the system message onward, `claude-opus-5-6` can call `db_query` like any declared tool, through a `tool_use` block with a name and input.

```python
import anthropic

client = anthropic.Anthropic()

response = client.beta.messages.create(
    model="claude-opus-5-6",
    max_tokens=1024,
    betas=["inline-tools-2026-09-15"],
    tools=[
        {
            "name": "get_weather",
            "description": "Get the current weather for a location.",
            "input_schema": {
                "type": "object",
                "properties": {
                    "location": {"type": "string", "description": "City name"},
                },
                "required": ["location"],
            },
        },
    ],
    messages=[
        {"role": "user", "content": "How many orders shipped yesterday?"},
        {
            "role": "system",
            "content": [
                {
                    "type": "tool_addition",
                    "tool": {
                        "type": "tool_definition",
                        "definition": {
                            "name": "db_query",
                            "description": "Run a read-only SQL query against the analytics database.",
                            "input_schema": {
                                "type": "object",
                                "properties": {"sql": {"type": "string"}},
                                "required": ["sql"],
                            },
                        },
                    },
                },
            ],
        },
    ],
)

for block in response.content:
    if block.type == "tool_use":
        print(block.name, block.input)
```